Stages 1 and 2 of the attack-surface-analysis pipeline in Anthropic's Claude Security plugin are designed to compose. Stage 1, Default Attack Surface Reduction, designs gates, which are patches that restrict reachability without changing default behavior. Stage 2 maps code that is reachable early, such as pre-authentication or 0-click. Among its unintended-early findings, stage 2 marks those that are reachable in the default configuration and unused by default functionality as candidates for gating in stage 1.